"Chat and Cowork unified" is one of the choices offered when picking the products for a smart report in an Enterprise organization. Selecting it runs the report against the new unified Claude experience, where chat and Cowork share a single conversation and Claude continues in a cloud sandbox managed by Anthropic when a task needs to run code or work with files.